After letting Claude tidy his literature notes for an afternoon, a doctoral student opens them again and faces a practical question. Which lines did he write himself, and which did the assistant add or change? He wants to check the new material before he builds his thesis chapter on it.

His notes are in Roam Research, a networked note-taking tool, and Claude made the changes through the Roam Research connector. Every change that Claude makes through this connector is attributed to a distinct "(AI)" author in the Roam graph, the body of notes that Claude worked in. The connector's listing on claude.com gives the reason: AI edits are always easy to find and review. The student looks for the changes credited to the "(AI)" author and reviews them separately from his own writing.